Hannah edits a weekly podcast recorded over Zoom with remote guests. She is sketching a small app to collect the raw files, and her first question is what should set it in motion.

According to the recording pipeline example in the Zoom plugin from Anthropic's knowledge-work-plugins repository, the trigger is a webhook, a message Zoom sends to your app when an event occurs. The pipeline begins by subscribing to recording-related webhooks, and `recording.completed` is the example event it names. When that webhook fires, the app fetches the recording files through Zoom's recordings endpoints, and downloading and storage come afterward. For Hannah, this means two pieces of work come first: setting up the subscription to `recording.completed`, and writing the handler that calls the recordings endpoints once the notification comes in.